Linked billing is a beta feature supported by Gumloop, an AI agent platform on the Claude Marketplace. It has one stated condition: Anthropic must bill the customer's Claude Platform organization directly. A customer who meets that condition can link the organization in Gumloop, after which Anthropic bills the customer for the Claude usage that takes place there.